**Which cost basis reports can TRES Finance export, and where does the type go?**

The tres-cost-basis skill in the TRES Finance plugin for Claude Code says the cost-basis-related report types include these five:

- `COST_BASIS_STACK_PER_ACCOUNT` shows inventory lots grouped by wallet.
- `COST_BASIS_STACK_PER_ASSET` shows inventory lots grouped by asset.
- `COST_BASIS_INVENTORY` gives full inventory detail.
- `COST_BASIS_ROLL_FORWARD` is a period-over-period roll forward.
- `REEVALUATION` holds reevaluation records, the adjustments to the fair market value of inventory lots at a point in time.

The chosen type is passed as the `exportFormat` parameter of the `organizationBalance` GraphQL query, for example `"exportFormat": "COST_BASIS_STACK_PER_ASSET"`. To see which exports are available, the skill uses the `availableReportTypes` query.